**When is a corrected plugin version ready for members?**

A `pass` or `warn` on its content scan is the signal that a corrected plugin version can replace the earlier one you rolled back to. That scan result does not switch members over, because rolling back a withheld plugin pins it permanently and the choice of version stays with you. This applies to organization-owned plugins in a `manual` marketplace. To make the switch with Claude Platform's Plugins API once the scan shows one of those two results, point `served_version_id` at the corrected version.